**Must I invent a new `tool_use` block to carry a delayed outcome?**

*I learned that a result belongs directly after its call, and my slow call is now several messages back.*

Don't invent one. Async tools on the Claude Messages API allow late results, which are results sent after a call's first `tool_result` block. A late result is tied to its call by repeating that call's `tool_use_id`, so it doesn't have to sit in the `user` message right after the call.

In the documented example, `toolu_01` first gets `status: "running"`, and `claude-opus-5-6` then calls `wait`. The last `user` message holds the final result under the original ID:

```json
{ "type": "tool_result", "tool_use_id": "toolu_01", "content": "227 passed, 1 failed: test_login" }
```

Models older than Claude Opus 4.8 return a 400 error for a late result.